**Q: I remember seeing AI tools in the Box connector for Claude, some for asking questions and some for pulling data out. Am I right that it has both kinds, and what are they called?**

You remember correctly: the Box connector for Claude includes both. The question-answering group has three tools, `ai_qa_single_file`, `ai_qa_multi_file` and `ai_qa_hub`, whose names point to one file, multiple files and a hub. The extraction group has two, `ai_extract_freeform` and `ai_extract_structured`. That makes five tools whose names begin with `ai_`. Administrators manage which of the connector's tools are available.